Requests to four Claude 4-generation models stopped working during 2026 on the Claude API and the other Anthropic-operated platforms. The November 30 retirement, after a September 30 deprecation, took out `claude-sonnet-4-5-20250929`. The August 5 retirement, after a June 5 deprecation, took out `claude-opus-4-1-20250805`. Earlier, the June 15 retirement followed an April 14 deprecation and covered two models, `claude-sonnet-4-20250514` and `claude-opus-4-20250514`. Status on partner-operated platforms can be different, since they set their own retirement dates.